`effort` is the frontmatter field that sets the effort level for an agent when it runs as a Claude Code subagent. The options are `low`, `medium`, `high`, `xhigh` and `max`, and which of them are available depends on the model. This value overrides the session's effort level, but it does not override the `CLAUDE_CODE_EFFORT_LEVEL` environment variable.

```yaml
---
name: repo-auditor
description: Audits a large repository and reports what it finds
effort: high
---
```